**How to add a logging wrapper to a Claude Code hook**

A hook is a custom shell command that Claude Code runs automatically when a targeted event occurs. Anthropic's December 11, 2025 article on configuring hooks suggests beginning with a single simple hook aimed at a real friction point, such as a PostToolUse formatter, whose feedback is immediate and visible. When you need a record of how a hook ran, the article offers a small bash wrapper.

**Step 1. Write log-wrapper.sh.**

```bash
#!/bin/bash
LOG=~/.claude/hooks.log
INPUT=$(cat)

TOOL=$(echo "$INPUT" |
 jq -r '.tool_name // "n/a"')
EVENT=$(echo "$INPUT" | jq -r '.hook_event_name // "n/a"')

echo "=== $(date) | $EVENT | $TOOL ===" >> "$LOG"

echo "$INPUT" | "$1"
CODE=$?

echo "Exit: $CODE" >> "$LOG"
exit $CODE
```

The script stores stdin in a variable, appends the timestamp, event name and tool name to ~/.claude/hooks.log, and pipes the saved input on to your real command.

**Step 2. Put the wrapper in front of your command.** In the hook's `command` field, the wrapper's name comes first and your script follows. The example below is a PreToolUse hook whose matcher, the filter that selects which tools trigger it, is "Bash". Replace the placeholder your-tool-command.py with your own script.

```json
{
  "hooks": {
    "PreToolUse": [
      {
        "matcher": "Bash",
        "hooks": [
          {
            "type": "command",
            "command": "log-wrapper.sh your-tool-command.py"
          }
        ]
      }
    ]
  }
}
```

**Step 3. Read the log.** Each run adds a header line and then a line beginning with "Exit:" that holds your command's exit code. The wrapper finishes with `exit $CODE`, so it hands back the same code that your script returned.